A network that lets outbound traffic leave only through a proxy needs an exception for Git when you run self-hosted Claude Managed Agents. Your server opens its connection to the Git host itself, so the network must permit that link. Configuring `HTTPS_PROXY` won't provide the path, because Git traffic from the server doesn't use it.